Developers integrating WorkOS features such as SSO, Directory Sync, RBAC, Vault, or Audit Logs can get Claude skills for that work from the Claude marketplace. The same set of skills also addresses AuthKit, migrations, and API references. These integration skills are packaged together as a single marketplace plugin, and that plugin is named WorkOS.